Some Model Context Protocol (MCP) connections involve only machines, with no end user present to go through an interactive authorization step. To cover these machine-to-machine cases, a proposal dated 2025-07-23 recommended that the MCP authorization specification allow the OAuth client credentials flow. The proposal is SEP-1046, "Support OAuth client credentials flow in authorization". It is Final and describes the design as accepted at that time; any later changes appear in the current MCP specification and its changelog instead.